**Pairing conversation: tearing down finished sessions on self-hosted Claude Managed Agents**

**New engineer:** I have a dozen finished sessions that use a memory store. Can I loop over them and delete each one?

**Operator:** Not in one step. The sandbox may not have saved a session's latest memory changes, and unsaved changes can't be recovered. Archive first, wait 2 minutes, then delete.

**New engineer:** Then I'll paste in a cURL sample to archive them.

**Operator:** Read the host before you run it. If it says `https://api.anthropic.com`, your credential goes to Anthropic. Swap in `$ANTHROPIC_BASE_URL` so it points at our server.

**New engineer:** Done. One archive request got refused, though.

**Operator:** Look at that session's state. The server can refuse to archive a session that's `running`, so wait until it isn't. Did you copy the `/workspace` files from the others?

**New engineer:** I planned to do that afterward.

**Operator:** Archiving removes the volume, so copying has to come first. Do it now for the ones that are left.

**New engineer:** We're on Docker Compose and disk space is getting low. Is there a cleanup for that?

**Operator:** Yes, while the disk isn't yet full. Copy what you need from finished sessions and from any past the idle limit, and archive the finished ones from your API client. Export `COMPOSE_PROJECT_NAME` if the stack has a custom project name. Then, from the directory holding `docker-compose.yml`, run this:

```bash
docker compose exec sandbox cma-clean-workspaces now
```

It removes the volumes of sessions that are archived or past the idle limit, and their files are permanently deleted.